Asking for a plan first is a recommended practice for Claude's Databricks integration. Complex analyses may require multiple steps, for instance a Genie query that translates a question into SQL, calls to custom Unity Catalog functions, and an AI Search over indexed documents. For such a task, the user asks Claude to lay out a plan and then reviews the approach that Claude proposes.